**Values of `check` in `BetaExternalStorageFailedCheck` (Claude API, beta)**

The `check` field of `BetaExternalStorageFailedCheck` names a check that a registered bucket (External Storage) failed during verification. The Claude API lists 36 values for it, and new names may be added. The list includes:

```
already_registered   assume_role          bucket_empty
bucket_policy        default_encryption   kms_key_refused
lifecycle_rules      object_lock          ownership_enforced
public_access_block  region               replication
versioning
```

It also holds trust checks such as `trust_ingest_role`, `trust_read_role` and `trust_verify_role`.